Closing a litigation matter calls for its row in the log, the context recorded at intake, and a place to add the last entry. Three files under `~/.claude/plugins/config/claude-for-legal/litigation-legal/matters/` supply these: `_log.yaml` holds the row, `[slug]/matter.md` holds the intake context, and `[slug]/history.md` receives the appended final entry, with `[slug]` standing for the matter's identifier. Loading all three is the context step of matter-close, a skill in the litigation-legal plugin of Anthropic's claude-for-legal repository.